Search and retrieval topics, including BM25 lexical search, reranking of results, contextual retrieval and a multi-index pipeline, are grouped together in Claude Academy's course "Claude with Google Cloud's Vertex AI." Learners reach them after lessons on chunking text, on text embeddings, and on the full RAG flow and how to implement it. RAG stands for "Retrieval Augmented Generation," which is also the name of the module.